An engineering director must decide how to judge an AI coding rollout and is tempted to count how quickly code gets generated. Yusuke Kaji, General Manager of AI for Business at Rakuten, chose a different yardstick, as quoted in Anthropic's case study on Rakuten's use of Claude Code. "Speed and ROI are our key metrics," Kaji said. "We measure success by how quickly we can deliver value to customers, not just how fast AI can write code." ROI means return on investment. Kaji described the goal in similar terms: "It's about multiplying what each team can achieve, not just automating existing tasks." Rakuten's reported result fits that framing: average time to market for new features fell from 24 working days to 5 days.